`bedrock-runtime` is the Amazon Bedrock endpoint that serves Claude through the `InvokeModel` and `Converse` APIs. Its supported feature highlights include:

- the Messages API
- thinking
- structured outputs
- citations
- tool use, including the Bash tool, Computer use tool, Memory tool and Text editor tool

These are highlights and not a full inventory. For any other feature, read the Availability section on that feature's page.